**Which skills did this session's agent actually have attached? I can't tell from the conversation.**

Check the Resources tab of the Inspector, the side panel in the Claude Console session viewer. For a Claude Managed Agents (beta) session, that tab lists the skills attached to the session's agents.

It covers more than skills. Mounted files, repositories, and memory stores appear at their container paths. For each memory store, you can see the memories it holds and the changes this session made to them. Files that the agent wrote to `/mnt/session/outputs` are listed there too, so the same tab confirms whether an expected output file was produced. You need to be a Developer or Admin to open the session viewer.